Augment Code is a North American company whose AI-powered development tools use Claude on Google Cloud. Among the results listed in Anthropic's case study on Augment is the scale of code it has handled: with Claude on Google Cloud, the company processed millions of lines of code across hundreds of customer codebases.